Tracking an agent's progress in Claude's Managed Agents is done with session events. There is no option to set `display` to `"titles"` there, because an agent lacks the `thinking` field in which that setting lives. The short status lines that this value produces, known as thinking titles, are a beta feature restricted to the Messages API, where a streamed request can carry a `thinking` object.